**Token efficiency of Claude Skills**

Claude Skills use about 90% fewer tokens than manual instructions, according to the Claude Cookbook notebook "Claude Skills for financial applications" (October 15, 2025). The figure is approximate, written as "~90%", and appears among the notebook's key takeaways under the statement that token efficiency is excellent. That notebook generates documents with the Excel, PowerPoint and PDF Skills, using `claude-sonnet-5-5` and the Anthropic Python SDK.